### Claude Managed Agents on Amazon Bedrock in the Anthropic PHP SDK

Claude Managed Agents on Amazon Bedrock gained support in the Anthropic PHP SDK (anthropic-sdk-php) with version 1.16.0, which was released on 2026-12-01. The release had a second feature, the `storage_not_ready` error code. A PHP project pinned to version 1.15.0 or earlier lacks both additions and needs an upgrade to 1.16.0 or later before it can use the SDK's support for Managed Agents on Bedrock.